Some organizations reach one MCP server two ways: from claude.ai through an MCP tunnel in Claude Enterprise, and from clients on their own network, such as Claude Code on members' computers. When the local clients read the OAuth metadata documents to sign in, writing tunnel hostnames into those two documents locks them out, since all readers get the edited URLs. That editing method is called split metadata, and it doesn't suit this setup. The connector setting **Tunnel OAuth configuration** is the method to use in its place.